Twenty invites per page is the size the Claude API uses when an organization's invites are listed without a page size being specified. A caller can ask for as few as `1` or as many as `1000` in a single page. The setting that does this is the optional `limit` query parameter of `GET /v1/organizations/invites`, the List Invites endpoint in the beta organization API. For example, `?limit=1000` requests the largest page allowed.